An organization admin can keep a Claude artifact unlisted by locking it, so that its owner is unable to list it again, and can later lift that lock. Locking leaves the set of people who can open the artifact exactly as it was. Setting or removing the lock is reported by Anthropic's Compliance API at `GET /v1/compliance/activities`, with an `action` of `locked`, `unlocked` or `unspecified`, under the activity type `claude_artifact_listing_lock_updated`.